**Q: What problem was programmatic tool calling on the Claude API actually built to solve? Regular tool use seems to work fine.**

Regular tool use works, but each call costs a full round trip. Claude requests a tool, the result is placed in its context, Claude reasons over it, and only then does it request the next tool. Every one of those cycles adds latency and tokens.

Take an order-support task: read a profile, look up orders, check inventory. That sequence needs three round trips, and most of the data gathered along the way is never used again. Programmatic tool calling targets that overhead by letting Claude compose the calls into one script, which keeps the intermediate results out of its context.